**The Network tab in the MCP Inspector web client**

The Network tab shows the HTTP layer of a connection, and it applies to MCP servers that use SSE or Streamable HTTP. It lists status codes, request and response headers, and bodies. On modern connections (the Inspector distinguishes a legacy and a modern protocol era), it highlights the standardized `Mcp-*` headers and decodes sentinel values. Server Card and AI Catalog requests have a category of their own, `discovery`, which sits beside the `auth` and `transport` categories.